**Keyboard editing improvements in Claude Code**

Users of Kitty, Ghostty, WezTerm and iTerm2 can press Shift+Enter in Claude Code without editing their terminal configuration first. Vim users can join lines with `J`, indent with `>>`, dedent with `<<`, and paste with `p` or `P`. Yanking uses the `y` operator along with `yy` and `Y`, while repeating an f/F/t/T motion uses `;` or `,`. Text objects such as `iw` and `a(` are supported too. Claude Code 2.1.0 delivered these keyboard changes.